Tomás runs a university computer lab. He wants Claude Desktop to start only when a student launches it, and he does not want it answering special app links clicked on web pages. His first idea was a cleanup script that runs after each install.

A managed configuration key in Claude Desktop makes the script unnecessary. The links in question are deep links, which begin with `claude://`. Release v1.6889.0 (2026-05-08) added `disableDeepLinkRegistration`, a boolean key that disables claude:// deep-link handling.

Tomás sets `disableDeepLinkRegistration` to `true` in the lab's MDM (device management) profile, which reaches machines as a plist or through the registry. The name is phrased as a negative, so `true` is the value that switches the handling off. The lab image needs v1.6889.0 or later, since the key first shipped there.